**Finding endpoint values for Claude for Government single sign-on**

An address ending in `/.well-known/openid-configuration` points to an identity provider's OpenID Connect (OIDC) discovery document, and that is where a tenant administrator gets the endpoints for Claude for Government. The values should be transferred exactly as they appear. A Microsoft Entra agency can expect `/v2.0` at the end of its issuer value. In the OIDC form, the four endpoints go into **Issuer**, **Authorization URL**, **Token URL** and **JWKS URL**.